"Why does it matter what we call the goal, if we're editing the same prompt either way?" asks a developer on a crossword app whose clues are written by Claude and graded by a fixed eval.

It matters because the goal steers two working parts of the `/claude-api hillclimb` loop. The first is the primary target given to the analyzer, the step that reads transcripts each round and proposes changes. The second is the metric that the stopping condition, the rule for ending the climb, is phrased against.

If the developer chooses to raise clue quality, the analyzer is pointed at clue quality, and the stopping rule is written in terms of that score. If he chooses to cut latency, the analyzer is pointed at `latency_s` and the stopping rule refers to latency, while clue quality is held within noise of the baseline.